An exact-subject attribute condition on the Google Cloud provider for Claude Tag refuses each new agent until you add its subject. IAM grants and VPC Service Controls rules that name individual agents need the new agent added too, whether the condition lists exact subjects or uses the organization-wide prefix form. An agent is Claude's identity in a Slack channel. A new channel gets its own, except in cases such as a public channel shared across workspaces in your Enterprise Grid. Each group DM gets one as well, and so does each direct message from a member without a Claude account.